Picking the next change to a Claude app in an eval hillclimb (a series of rounds, each trying a change and scoring it) has to happen without sight of test-split content. That constraint on the change-proposing session carries over to reporting: a results page made in addition to `report.html` can show only a limited amount about test cases, and none of it may influence what is tried next. The principle is known as keeping the held-out set held out.